# Briefing: Creating a Credential in a Managed Agents Vault

**The call.** The beta Claude API for vaults creates a credential with a `POST` to the vault's credentials path. A `GET` to that same path lists the vault's credentials.

```
POST /v1/vaults/{vault_id}/credentials
GET  /v1/vaults/{vault_id}/credentials
```

Three groups of types describe settings that vault credentials can carry.

**Networking.** `BetaManagedAgentsCredentialNetworkingParams` is a union, so a value of this type takes one of two forms: the unrestricted form, `BetaManagedAgentsUnrestrictedCredentialNetworkingParams`, or the limited form, `BetaManagedAgentsLimitedCredentialNetworkingParams`.

**Injection location.** A credential's secret value is substituted for a placeholder in an outbound request, and `BetaManagedAgentsInjectionLocationParams` sets where that substitution may happen. The object has two booleans, each optional. The `header` field covers a placeholder that appears in a request header value, and the `body` field covers a placeholder that appears in the request body. An object that allows substitution in header values but not in the body looks like this:

```json
{"body": false, "header": true}
```

**OAuth refresh.** For a credential created with refresh support, the OAuth refresh token parameters are described by `BetaManagedAgentsMCPOAuthRefreshParams`. Two related types cover other stages. Credential responses return the refresh token configuration as `BetaManagedAgentsMCPOAuthRefreshResponse`, and changes to that configuration are expressed with `BetaManagedAgentsMCPOAuthRefreshUpdateParams`.